`PUT /crm/v4/objects/{from}/{fromId}/associations/default/{to}/{toId}` belongs to the HubSpot CRM v4 associations API and links two records using the default association type, which is the unlabeled one. The request carries no body. The related `DELETE` call, whose path lacks the `default` segment, removes all associations between the two named records. The HubSpot plugin in `anthropics/claude-tag-plugins` lists both endpoints in its API reference.

```
PUT /crm/v4/objects/{from}/{fromId}/associations/default/{to}/{toId}

DELETE /crm/v4/objects/{from}/{fromId}/associations/{to}/{toId}
```